**Staying connected through an overnight remote task**

Renewing Claude Code's sign-in on a remote machine during a long run requires Claude Desktop to be open and connected, on a computer that stays awake, online, and with its lid open. If the network drops, a login that prompts for a password, passphrase, or code gets in the way of reconnecting, so avoid such logins for both the machine and any jump host. These steps apply to a Claude Desktop SSH session, signed in with a Claude account, whose task runs past six hours.